A research agent on Claude Mythos 5.2 runs for hours and outgrows its context. Its developer wrote a routine that summarizes old turns in place while keeping recent turns and their thinking blocks. Requests then began returning 400 errors.

The routine changes earlier messages, which fails the prefix check: the comparison of `system`, `tools`, and earlier messages with what preceded each thinking block when it was produced. The check compares what the developer sent, not what Claude read. Compaction at a token threshold, where the API writes the summary, and context editing alter only what Claude reads, so neither ever counts as a change. Letting the API summarize this way can replace the home-made routine. On-demand compaction is a different case, with its own conditions for kept thinking to stay valid. If the routine stays, the alternative is to remove the thinking from the kept turns.